**Team figures that add up to more than the company**

A business intelligence developer builds a pie chart of Claude chat project usage by team, and the slices total more than the organization-wide number. He suspects a bug in his query.

The result is expected. His data comes from the Claude API's Get Chat Project Usage endpoint, `GET /v1/organizations/analytics/apps/chat/projects`, which serves Claude Enterprise organizations through an API key with the `read:analytics` scope. With `group_by[]=rbac_group_id`, results are broken out by RBAC (role-based access control) group, and a user is attributed to every group they held at any point during each covered UTC day. An employee in both Sales and Marketing, or one who switched between them that afternoon, counts under both. The grouped rows are therefore not an exclusive partition and can sum above org-level totals. He swaps the pie chart for one bar per group and stops deriving the company figure from those rows.